**Checklist for the Owner: the claude.ai side of removing an MCP tunnel**

In Claude Enterprise, removing an MCP tunnel is shared between an Owner or Primary Owner, who works in claude.ai, and an operator, who runs commands on each install of the tunnel stack. The four steps alternate between them: connectors (Owner), stopping the stack (operator), archiving (Owner), deleting stored credentials (operator). No step starts until the previous one is finished.

**Before starting.** Look at the tunnel's page. A research preview tunnel carries a **Beta** badge or **Beta token**, or lacks the **Connect tokens** section. For such a tunnel, read "Upgrading from research preview" before going further.

**First turn: connectors.** Open **Organization settings > Connectors** at https://claude.ai/admin-settings/connectors. Find the custom connectors whose target is the tunnel domain and remove each of them. The operator can then stop every install.

**Second turn: revoke, then archive.** When the operator confirms that all installs are stopped, go to **Organization settings > Tunnels** at https://claude.ai/admin-settings/tunnels and open the tunnel.

1. In the **Connect tokens** list, open the three-dot menu of each token and select **Revoke**.
2. Do the same for every entry under **Setup tokens**.
3. Open the three-dot menu at the top of the page and select **Archive**.

Revoking is a separate action because an archive does not revoke any token. The archive cannot be reversed, and it cuts the connection of the tunnel's clusters and hosts. After it, hand back to the operator for credential deletion on every install.